Create Bundle Credential, a beta Claude API endpoint for Claude Tag, returns an object with `type: "bundle_credential"` and an `id` starting with `apc_`. The object also carries `bundle_id`, `display_name`, `allowed_hosts`, `path_prefixes`, `auth`, `read_only`, `created_at`, `updated_at` and `last_used_at`. The `auth` part has no secrets, so a bearer credential shows only its header names. `last_used_at` is the time the credential was last sent; it is null when the credential never was, and it can trail the last use.